Choosing where a declined Claude request gets retried comes down to two trade-offs, and both ready-made choices are in beta. A team that wants one setting on its SDK client, and accepts an extra request for each retry, picks client-side fallback. A team that wants the Claude API to retry inside the original request, and can live with naming permitted models only, picks server-side fallback.